A developer making a terse terminal assistant for system administrators finds the remarks Claude writes before each lookup too chatty for the product. He has been trimming them with string manipulation after they arrive.

These remarks are ordinary `text` blocks that can precede a `tool_use` block, the block holding a tool call, in a Claude Messages API response. Both their style and their content respond to prompting. One way is the system prompt, where he can state that a remark before a tool call should be a single short sentence naming the host being checked. Another is to include `<examples>` in the prompt that demonstrate the tone:

```
<examples>
Checking disk usage on web-01.
Looking up the last restart of db-02.
</examples>
```

Prompting guides the text without fixing it. Wording can still differ between responses, so his code shouldn't depend on an exact format.